**Yesterday I edited my agent, and today's new Claude Managed Agents sessions picked up the edit even though my Python code is unchanged. Why?**

Most likely your code passes `agent` as a bare ID string. In Managed Agents (beta), that shorthand on session create always means the agent's latest version, so an update reaches every session you create afterwards. To run one specific version, send a pinned reference, an object holding `type`, `id` and `version`:

```python
# latest version
agent="agent_abc123"

# a specific version
agent={"type": "agent", "id": "agent_abc123", "version": 2}
```

Both are valid values for `agent` in `client.beta.sessions.create`. To see which versions exist before pinning one, call `client.beta.agents.versions.list`.